On a games studio's tools team, Yuki keeps a text file of house rules and pastes it into Claude Code every time she starts work. When she forgets, the code ignores the team's naming style and she has to explain again how tests are run.

A `CLAUDE.md` file is the fix when Claude Code does not follow a codebase's conventions. Yuki does not have to write it from nothing, because Claude Code generates one from the repository with this command:

```
/init
```

Once the file exists, she adds what the team knows: its conventions, its test commands and any directories that should be avoided. The rules from her text file belong there, and with them in `CLAUDE.md` the assistant stops re-asking about the team's conventions.